**Question:** PeakVI finished training. How do I get from here to clusters and a UMAP plot?

**Answer:** Extract the model's latent representation, then run scanpy's neighbor, UMAP and Leiden clustering functions on it. For single-cell ATAC-seq data, the PeakVI reference in the scvi-tools skill of Anthropic's Bio-Research plugin stores the latent space in `adata.obsm["X_PeakVI"]`. It computes neighbors from that representation with `n_neighbors=15`, computes the UMAP, and runs Leiden clustering at a resolution of 0.5. The final call colors the plot by cluster and by batch.

```python
adata.obsm["X_PeakVI"] = model.get_latent_representation()

sc.pp.neighbors(adata, use_rep="X_PeakVI", n_neighbors=15)
sc.tl.umap(adata)
sc.tl.leiden(adata, resolution=0.5)

sc.pl.umap(adata, color=['leiden', 'batch'], ncols=2)
```

Here `model` is the trained `scvi.model.PEAKVI` model and `sc` is scanpy.